**Which git credential helpers work with Claude Code's background auto-update when a private plugin marketplace is on HTTPS? I'm on a Mac, and some of my colleagues use Git Credential Manager.**

Both setups work, provided the credential is already stored. Background auto-update is Claude Code's unattended refresh of marketplaces and installed plugins, and its check for new commits never prompts. On an HTTPS remote, the check is authenticated by a git credential helper that can hand over a stored credential without asking anything. The macOS Keychain helper, Git Credential Manager and `git-credential-store` all behave this way once they hold a credential for the host. Before that point there's nothing for them to supply, so have each person sign in to their helper first.